**Hold the recommendation until the new number is official**

A recommendation cannot rest on a measurement that only a scratch script has produced. If such a measurement alters the preferred variant during a `/claude-api hillclimb` run on a Claude-powered app, the loop stops to absorb it. The runner's grader gains the metric first, which puts it on each result row. Next comes its declaration in `_state.json` under `metrics`. Variants from earlier rounds are then re-graded in place so that all are compared on equal terms, and last, the status table and report are rebuilt. Only then is a variant recommended.